**Investigating target roles without piecing the information together by hand**

An in-depth study of target roles and companies can leave a job seeker collecting scattered information and fitting it together alone. Claude has a feature that takes over this gathering: Research, found in the (+) menu of the chat bar. It looks through both the person's tools and the web, then hands back a thorough report with its sources cited, so the person does not have to assemble the pieces.